**My weekend project has three tools. Am I missing out by not adding search?**

*First time using tools with the Claude API. I keep reading about the tool search tool and `defer_loading`.*

Stay with standard tool calling, where all definitions go into Claude's context up front. The tool search tool exists to discover and load tools on demand from a large catalog, and `defer_loading: true` marks the tools to hold back until a search finds them. Ordinary tool calling fits better in three situations: the app has fewer than 10 tools, every request uses every tool, or all the definitions together total less than 100 tokens. With three tools you fall under the first case. Revisit the choice once you reach 10 tools or your definitions exceed 10k tokens.